**Building a record of past events before resuming in Go**

A nightly invoice-reconciliation worker gets restarted halfway through an agent's job. Its developer has the session ID saved and needs to know which events already happened before reading new ones.

With Claude Managed Agents in the Go SDK (under `client.Beta`), the worker opens the event stream, then walks the history with an auto-paginating iterator and stores every ID in a set:

```go
stream := client.Beta.Sessions.Events.StreamEvents(ctx, session.ID, anthropic.BetaSessionEventStreamParams{})
defer stream.Close()

seenEventIDs := map[string]struct{}{}
history := client.Beta.Sessions.Events.ListAutoPaging(ctx, session.ID, anthropic.BetaSessionEventListParams{})
for history.Next() {
    seenEventIDs[history.Current().ID] = struct{}{}
}
if err := history.Err(); err != nil {
    panic(err)
}
```

The stream buffers while the listing runs, which is why it opens first. `history.Next()` advances, `history.Current().ID` gives the event's ID, and `history.Err()` reports a failure once the loop ends. The `map[string]struct{}` then lets the worker skip known events when it reads the live stream.